**Troubleshooting an investment memo drafted by Claude**

These entries apply when Claude writes a Word investment memo from financial data connectors, a workflow that uses capabilities available to Claude Enterprise customers and may require subscriptions or licenses with the data providers.

**Claude returned far more data than the memo needs, or left out a key metric.**
With multiple tools and sources connected, Claude has a very large pool of financial data to draw from. Either outcome can follow from a prompt that gives no specific references. Rewrite the request with clear direction about which figures your analysis requires. Doing so saves time and improves accuracy.

**The memo looks plain, and the tables seem unformatted.**
You may be judging the in-chat preview, which does not always display the document's final typography, spacing hierarchy or formatted tables. Download the memo and open the file, where you can see the complete output and keep editing it.

**You cannot tell where a number came from.**
Ask for citations. Claude can trace every figure and claim in the memo back to its origin. A request such as this one works: "Cite the exact source for each metric—I need to see platform name, date pulled, and which filing or transcript."

**The memo falls short in quality.**
Change one setting at a time, in a fixed order. Begin with your default model. If the result disappoints, raise the effort level in the model menu and try again. Move to a more capable model only if the memo is still inadequate after that.